Pay for a job depends on several factors: its function and specialization, whether it sits on an individual contributor (IC) or management level, geographic adjustments, whether the employer is a startup, a growth company or a public one, and whether the industry is tech, finance or healthcare. Summarized as role, level, location, company stage and industry, these are the five key variables listed by the `/comp-analysis` skill in Anthropic's HR plugin.